"Give AI the context and goals it needs" is a section of AI Fluency for Scientists (beta) on Claude Academy. It starts from the observation that AIs tend to give generic answers unless they have context about your work. It shows what an AI needs to know to be helpful and how to make that context persist between sessions. Learners finish with an AI that already knows their research, methods and goals, plus five experiments to try with it.